**Getting an undelivered agent team message through**

When another agent holds the inbox lock too long, a message between members of a Claude Code agent team can fail, but that contention is temporary and a resend by the sender clears it. A full disk or missing write access can block the mailbox write as well. To rule those out, look at free disk space and verify that your user has write access to the files and directory at `~/.claude/teams`.